**Can I hardcode a single context size constant for all Claude models in my config?**

No, make it a per-model setting. A context window holds the conversation history plus the new output Claude generates, and its capacity depends on which model you call. The upper end is 1M tokens, and most Claude models have that 1M-token window. Others have 200k tokens, so one shared constant would be wrong for part of the lineup.

For the real values, open the "All models" table in the Claude Platform documentation. It gives two numbers for each model, the context window and the output limit, and both are worth recording in your config.